To hand a client work that the client must carry out, a Model Context Protocol (MCP) server on version 2026-07-28 labels each request with an identifier of its own choosing and collects the requests in a map. The schema's example uses the labels `github_login` and `capital_of_france`, each pointing to a request object with a `method` (`elicitation/create` and `sampling/createMessage` respectively) and its `params`. This map of server-initiated requests is the `InputRequests` type, carried in the `inputRequests` field of an `InputRequiredResult`.